A computer science student, Lena, is filling in the build settings for a class project and gets stuck on two questions: which folder holds the finished output, and which folders should be kept between builds. Her project is the Claude Customer Support Agent quickstart from the anthropics/claude-quickstarts repository, deployed with AWS Amplify.

Both answers sit under `frontend` in the quickstart's Amplify YAML file:

```yaml
  artifacts:
    baseDirectory: .next
    files:
      - "**/*"
  cache:
    paths:
      - .next/cache/**/*
      - .npm/**/*
```

The `artifacts` block sets `baseDirectory` to `.next` and lists the files as `"**/*"`. The `cache` block names two paths, `.next/cache/**/*` and `.npm/**/*`. The second one lines up with the preBuild command in the same file, `npm ci --cache .npm --prefer-offline`, which points npm's cache at `.npm`. Lena copies these lines exactly into the YAML editor before moving on to the service role step.